Priya runs cloud access for a logistics company, and a developer has asked her for "whatever permissions Claude Code needs" to reach Claude through Amazon Bedrock. She doesn't want to hand over full Bedrock access. An IAM policy, AWS's permission document, can grant just four Bedrock actions across three resource types, with this statement:

```json
{
  "Sid": "AllowModelAndInferenceProfileAccess",
  "Effect": "Allow",
  "Action": [
    "bedrock:InvokeModel",
    "bedrock:InvokeModelWithResponseStream",
    "bedrock:ListInferenceProfiles",
    "bedrock:GetInferenceProfile"
  ],
  "Resource": [
    "arn:aws:bedrock:*:*:inference-profile/*",
    "arn:aws:bedrock:*:*:application-inference-profile/*",
    "arn:aws:bedrock:*:*:foundation-model/*"
  ]
}
```

The resources cover inference profiles, application inference profiles and foundation models. If Priya wants something tighter, she can replace the wildcards in `Resource` with specific inference profile ARNs. The full policy also has a second statement for AWS Marketplace subscriptions. These `bedrock:` actions don't cover Bedrock's Mantle endpoint, which has its own `bedrock-mantle:` actions.